**For the `INVALID_JSON` error I return to Claude, I was going to use an f-string. It's one key, so why bother with a library?**

The value you're wrapping is malformed tool input, and it can contain quotes and other special characters. A JSON library escapes those correctly, which string concatenation does not do for you. So when fine-grained tool streaming (`eager_input_streaming: true`) on the Claude API gives you unparseable input, build the wrapper with the library. In Python, with `raw_input` as the string accumulated from `partial_json` fragments:

```python
import json

content = json.dumps({"INVALID_JSON": raw_input})
```

Send `content` as the `content` of a `tool_result` block with `is_error` set to `true`.